The `anthropics/claude-tag-wif-gateway-sample` gateway maps the verified claims of a Claude Tag identity token to a principal, meaning an identity in the operator's own system. The mapping comes from a config file and can take three forms. Exact match on the token subject is the preferred one. An organization-wide mapping by subject prefix is optional, and a mapping based on the `slack_channel_id` claim is shown as an alternative. The logic is in `gateway/mapping.py`.